**My Managed Agents `configs` entries have no `type`, but the response shows one. Is my request malformed?**

It's fine. In Claude Managed Agents (beta), `configs` is the array of per-tool settings on the built-in toolset, and `type` on an entry is optional because the server works it out from `name`. Every response includes it, whether you sent it or not. This is accepted:

```json
{
  "type": "agent_toolset_20260401",
  "configs": [
    { "name": "web_fetch", "enabled": false }
  ]
}
```

Any request whose entries use only `name`, `enabled` and `permission_policy` is valid either way, with `type` or without it. The SDKs do give each built-in tool its own entry type, but that typing leaves the serialized JSON unchanged.